# Limits on outbound connections from Kubernetes sandboxes

Claude Managed Agents can run its self-hosted sandboxes on a Kubernetes cluster, with one gVisor pod for each session. The Helm chart `cma-sandboxes` installs them. Two known gaps of this recipe concern outbound traffic, and they work in opposite directions: one blocks connections that an operator might expect to succeed, and the other leaves some traffic less restricted than an operator might assume.

**The trust store.** A trust store is the set of root certificates that a program accepts as the end of a TLS certificate chain. In both images of the recipe, four roots are absent from it: AAA Certificate Services, emSign Root CA - C1, emSign ECC Root CA - C3 and emSign ECC Root CA - G3. The consequence has two conditions. The program must be one that reads the image's store, and the remote service must have a chain that terminates only at one of the four missing roots. When both hold, the TLS connection cannot be made. An operator planning which services a sandbox will call can compare each service's root against these four names in advance.

**The `fqdnGke` egress mode.** Egress is traffic leaving a pod, and the chart's `egress.mode` setting chooses how it is governed. With `egress.mode: fqdnGke`, DNS lookups are not filtered. The mode also has no list of excluded internal ranges. An operator who selects `fqdnGke` should therefore count neither DNS filtering nor such an exclusion list among the controls that the mode supplies.